**When access to the original cannot be shown**

A copyright claimant with no proof that the defendant had access to the work can still establish copying if the resemblance is so great that independent creation is unlikely. This route is called striking similarity. Where access can be proved, the claimant instead pairs it with shared features that are probative of copying, a route known as access plus probative similarity. Both routes are listed in `/ip-legal:infringement-triage`, a skill in Anthropic's claude-for-legal repository, as part of its copyright mode.